# Pull Request Description: Faster Nightly Listing Reviews

This change touches a Claude API agent that checks marketplace listings with tools and returns a decision to a moderator queue.

**Structured outputs for the decision.** Free-text answers opened with an introduction, and our code had to parse the decision out of them. Structured outputs, the Claude API feature that enforces a response shape with a schema, fits that case. `decision` is now the first field, ahead of `notes`, because it is what the moderator acts on and the early tokens should be the useful ones.

**One fixed schema.** An earlier draft assembled a schema per listing category at request time. That was removed. Any new or altered schema waits once while it compiles, so per-request schemas risk that wait again and again. The schema and the tool set now stay constant, and the format never changes partway through a conversation, since that would invalidate the prompt cache too. Expect a wait on the first run after this deploys. A compiled schema stays cached only for a while after its last use, so a later idle stretch can bring the wait back.

**Experimental flag, off by default.** The flag adds an instruction not to write text between tool calls. Nobody reads that text here, which is the condition for trying it. It stays off until the eval (our scored listing set) reports, because commentary can help keep a model on track during long tasks, and quality may fall without it.

**Reviewer check.** Some Claude models write progress updates, and on those models the between-call notes come back as thinking blocks. The Thinking documentation lists them. Please confirm whether our model is included, and read its migration guidance, before the flag is tested.